`/lbo` is a slash command in the financial-analysis vertical plugin of Anthropic's GitHub repository anthropics/financial-services. Its definition lives in the file `plugins/vertical-plugins/financial-analysis/commands/lbo.md`, where the front matter gives its description:

```yaml
description: Build an LBO model for a PE acquisition
```

In that line, LBO stands for leveraged buyout and PE stands for private equity. A vertical plugin in this repository is a bundle of skills, slash commands and data connectors for one financial-services vertical.